A crowdfunding site plans an operations assistant on Claude Fable 5.1 with two slow custom tools. One collects backers' comments across a campaign. The other pays out funds to creators. The team intends to get both running in the background first and think about misuse after launch.

Async tools on the Claude Messages API suit the slowness: the app replies with a `tool_result` marked `status: "running"` and delivers the outcome later. The order of the plan should change, though. Safe handling of async tool output belongs before the build, and Anthropic's guide "Handle async tool output safely" is meant to be read at that stage.

Both tools fall under it. The comment collector returns text from outside the team's control. The payout tool takes a risky step, and safe handling matters most for such steps, with payments and deploys as typical cases.